"Why does this person's text show up three times?" asks a tester of a writing-style catalog built for a hotel group. The tool loops over three Claude Enterprise organizations, and one regional manager who belongs to all of them appears with identical wording in each result.

Nothing is broken. The tool calls the Compliance API's user preferences endpoint, `GET /v1/compliance/organizations/{org_uuid}/user_preferences`, which is in beta and available only for Claude Enterprise organizations. Its two values, `conversation_preferences` (**Instructions for Claude** in claude.ai) and `cowork_global_instructions` (**Global instructions** in Cowork), are account-level settings. They belong to the member's account, so the endpoint returns the same text under every Claude Enterprise organization that the member belongs to.

The catalog can store one entry per `user.id` and treat the repeats from the other organizations as duplicates.